Kofi set up a nightly job that clears old agent conversations out of Redis, and he expected it to tidy the worker machine's disk as well. The transcript files on disk were still there the next morning.

His agent runs on the Claude Agent SDK for Python with the reference Redis adapter for `SessionStore`, the protocol that mirrors session transcripts to a backend. The Redis copy and the local copy follow separate retention rules. Local-disk transcripts under `CLAUDE_CONFIG_DIR` are swept independently by the CLI's `cleanupPeriodDays` setting, so that setting is the one to look at for the disk.

The reverse also holds: the local sweep is not a cleanup plan for Redis. The adapter never expires keys on its own, so Kofi keeps his nightly job. The reference S3 and Postgres adapters have the same split. All three are reference code, not maintained for production.